A QA engineer named Tobias gave his test-running helper access to the shell and expected its commands to be approved automatically. They were not, and he can't see why, because the shell tool is right there in the helper's list.

The `tools` field of a Claude Agent SDK `AgentDefinition` decides which tools a subagent has available. Naming a tool in that array does not pre-approve it. In the TypeScript SDK, tools are auto-approved separately through `allowedTools` in the `query()` options:

```typescript
const options = {
  allowedTools: ["Read", "Grep", "Agent", "Bash(npm test *)"],
  agents: {
    "test-runner": {
      description: "Runs and analyzes test suites.",
      prompt: "Run tests and analyze the results.",
      tools: ["Bash", "Read", "Grep"]
    }
  }
};
```

If Tobias left `tools` out entirely, the subagent would inherit every tool that is available to subagents.